**When saving downloads from a Managed Agents session, I've always used the filename from the listing as the local path. A reviewer flagged it in my Go code. Why?**

Your code didn't pick that name. For files of a Managed Agents session (beta), `f.Filename` was chosen by the agent or by whoever uploaded the file, so save under the file ID, `f.ID`, instead. With the Anthropic Go SDK, create a directory per session once, then write each download into it:

```go
outDir := filepath.Join("session_files", session.ID)
if err := os.MkdirAll(outDir, 0o755); err != nil {
    panic(err)
}

// f is a listed file; data holds its downloaded bytes
if err := os.WriteFile(filepath.Join(outDir, f.ID), data, 0o644); err != nil {
    panic(err)
}
fmt.Printf("%s %q\n", f.ID, f.Filename)
```

The last line prints the filename next to the ID, so you can still tell which saved file is which.